**Server `version` for remote MCP servers**

The `version` field in `server.json` should align with the API version when a remote Model Context Protocol (MCP) server has one. This is a best practice for publishing to the MCP Registry, now in preview. In the example, server version `2.1.0` corresponds to the `v2.1` in the URL of the `remotes` entry:

```json
{
  "version": "2.1.0",
  "remotes": [
    {
      "type": "streamable-http",
      "url": "https://api.myservice.com/mcp/v2.1"
    }
  ]
}
```